Above every figure in an initiation report goes a caption patterned "Figure X - [Company] [Descriptive Title]", with numbers running sequentially and none skipped. Beneath it sits an attribution patterned "Source: [Specific sources with dates]". Tables have their own pair of rules, a header row with shading and a source line at the foot. The initiating-coverage skill's quality checklist, in the equity-research plugin of Anthropic's anthropics/financial-services repository, groups these under Figure & Table Formatting.